Another matter's files are off limits to Claude unless the `Cross-matter context` setting is `on`. For the active matter, Claude reads `matter.md` to pick up context and overrides, then saves its outputs in `~/.claude/plugins/config/claude-for-legal/corporate-legal/matters/<matter-slug>/`. These rules apply once matter workspaces have been enabled in the practice-level CLAUDE.md, and they are set out in material-contract-schedule, the skill in Anthropic's claude-for-legal corporate-legal plugin that builds a deal's material contracts disclosure schedule.